Before making any directory or file for a new Claude Code plugin skill, an author has two questions to settle: what concrete usage of the skill looks like, and which scripts, references and examples it will require. Usage examples are gathered first, and the resource plan comes second. These are steps 1 and 2 of the eight-step workflow in skill-development, a skill in the plugin-dev plugin from the anthropics/claude-plugins-official repository.